Working from a MacBook on a remote Linux machine, a machine learning engineer saw his formatting add-on's script begin running on the server under his own account. His team uses Claude Desktop through Vertex AI.

The script was a plugin hook. Claude Desktop v7.37095.0 (2026-11-24) changed SSH sessions from Mac and Linux computers on Bedrock, Vertex AI, Foundry or a gateway, so that most plugins' hooks run on Mac and Linux hosts as the SSH user. The hooks aren't guaranteed to run, so he shouldn't treat one as a check that always fires.

The change doesn't apply with the Enterprise Admin Console or with a Claude apps gateway that serves `code:` settings. To stop the hooks on a host, set `allowManagedHooksOnly` to `true` in Claude Code's managed settings on that host, adding `"parentSettingsBehavior": "merge"` in a new settings file.